# How to build a minimal eval for Claude API cost changes

A tradeoff lever is a change that exchanges cost for intelligence, such as lower effort or a cheaper Claude model. It needs eval evidence before you keep it. This recipe is the cheapest eval that can clear one.

**1. Record usage.** If your application does not log token usage, add `response.usage` logging first. That change is a free win (it costs no output quality), and it gives you a way to measure every later change when usage and cost reports are unavailable.

**2. Freeze the inputs.** Collect about 20-30 real requests, pulled from production logs or written by you. Every configuration runs the identical set.

**3. Pick the cheapest judgment that works.** The options are:
- golden answers to diff each output against
- a short rubric that a person scores each output on
- an automated checker, such as tests passing, JSON validating, or required fields being present

A model-graded judge is acceptable when nothing cheaper exists, but its calls are API spend too.

**4. Write the runner.** It is a script that sends the frozen inputs through one configuration, stores each output with its `response.usage`, and reports pass rate and cost per task. One invocation covers one configuration, and a sweep loops over them.

**5. Estimate the cost before running.** Use inputs × configs × baseline cost per task.

**6. Repeat trials.** Never keep or revert a lever because a single case flipped. Run more trials until the difference clears the noise. A set of this size, with repeated trials, is acceptable for per-lever decisions. The production cutover is held to the published bar of around fifty cases and at least five trials per configuration.